**Prompt caching on the Claude API: temporary experiment or standing setup?**

Standing setup. Prompt caching is one of the free wins, the cost levers that lower what you pay without lowering output quality. The others are input-token hygiene, loop hygiene, output-token hygiene and batch processing. Free wins are applied at the start of a cost-reduction effort, ahead of tradeoffs such as budgets, effort and model choice, which exchange cost for intelligence. Caching is meant to go in early with that first group and then stay on permanently. Keep it enabled while you try the later levers, and keep it enabled after the optimization work has ended.